**The Yelp plugin for Claude**

The Claude marketplace carries a listing for Yelp at claude.com/marketplace/plugins/yelp. A person adds the plugin through the listing's "Add to Claude" link. Its stated purpose is to help people discover local service professionals, restaurants and other nearby businesses, and then to connect with the ones that meet their needs.

Search is the starting point. A user can look for any local business need, and the results that come back are powered by Yelp. According to the listing, the business results feature Yelp photos, ratings, reviews, business information, service professional response times and more. Most of these items apply to businesses in general, while response times are described specifically for service professionals.

Under its Tools heading, the listing names a single tool:

```
yelp_search_local_businesses
```

The intended uses are ordinary ones. The listing's own wording is: "Use it for everyday local needs, from finding a contractor or auto repair shop to discovering a restaurant and making plans." Those examples cover both kinds of business that the listing calls out by name. A contractor or an auto repair shop is a provider of services, and a restaurant is a place that someone discovers and then plans around. In each case the sequence that the listing describes is the same: search for the need, view the Yelp-powered results, and connect with a suitable business.